**I keep seeing the word "playground" in the claude-plugins-official repository and I'm a bit lost. If Claude builds one for me with the playground skill, what will I be looking at, and what am I supposed to do with it?**

You will be looking at one self-contained HTML file laid out in three parts. Interactive controls sit on one side, a live preview sits on the other, and a prompt output runs along the bottom with a copy button. The playground skill in Anthropic's claude-plugins-official repository intends a simple loop: you adjust the controls, explore the result visually in the preview, and then copy the generated prompt back into Claude. That prompt carries the choices you made in the playground back to the conversation.